Campaign management inside Claude is covered by nine tools in one marketplace plugin on claude.com. Three of them carry "step" in their names: `create_campaign_step`, `delete_campaign_step` and `execute_campaign_step_action`. The other six refer to campaigns as a whole: `create_campaign`, `clone_campaign`, `delete_campaign`, `add_contacts_to_campaign`, `execute_campaign_action` and `get_campaign_metrics`. All nine appear on the listing for Seamless, the lead-finding and outreach plugin from Seamless.ai aimed at B2B companies.